Compaction, listed among the Claude API's advanced features, does not have a single trigger: it can be set off in more than one way, and a trigger config is part of setting it up. It works with a defined set of supported models, so model support needs checking first. Using it involves beta headers. Compaction can also be used together with streaming.